**Q: In `bypassPermissions` mode, Claude Code puts a time limit on critical-path removals and denies them. I tried a variable in settings.json to change that and nothing happened. What's the right way?**

The variable is `CLAUDE_CODE_DISABLE_DANGEROUS_RM_TIMEOUT`, and Claude Code ignores a copy delivered through a settings `env` block. Set it in the environment that launches Claude Code:

```bash
export CLAUDE_CODE_DISABLE_DANGEROUS_RM_TIMEOUT=1
claude
```

A value of `1` turns off the time limit and denials on critical-path removals in the `auto` and `bypassPermissions` modes. The removals aren't simply waved through. In `auto` mode they go to the classifier, and in `bypassPermissions` mode they get an untimed prompt wherever Claude Code can show one. Check your version too, since this requires Claude Code v2.1.281 or later.